**What a Claude Ship admin can do to Claude Approvals**

A Claude Ship admin has two ways to loosen Claude Approvals, the feature that adds a check to GitHub pull requests reporting who has to approve them. The admin can turn off the organization policy, which holds the organization's rules, or turn off Approvals itself. Count Claude Ship admins among the people who can loosen a policy when you review a repository's security.